**Q: The sourcing appendix in the S&P Global plugin's earnings preview must get long. Is it one unbroken table?**

It is divided up. The appendix is the table at the end of the HTML report that documents every claim the report makes, and the earnings-preview-single skill (S&P Global plugin, Anthropic's financial-services repository) has its rows grouped by section under subheadings. There are six groups: Financials, Valuation, Estimates & Consensus, Transcript Claims, News & Analyst Commentary, and Stock Performance. The skill also sets the appendix in a smaller font size of 10-11px.